On a call about a fleet-fuel-card dashboard, the customer's storage owner asks which review files Anthropic can remove from the bucket, and how. The developer had assumed any session of the role could delete anything it touches.

Removal is narrower in the Enterprise Frontier Safeguards (EFS) Terraform setup file for a customer-held Amazon S3 bucket on Claude Platform. The review role must be assumed with a particular source identity, the purpose name attached to the session:

```hcl
Condition = { StringEquals = { "aws:SourceIdentity" = "anthropic-efs-review-removal" } }
```

With it, the role gets `s3:ListBucketVersions` and `s3:DeleteObjectVersion` on `review-cases/*`, `review-summaries/*` and `review-notices/*`. `review-responses/*` is absent from that list, so the review policy allows no deletion there. Plain `s3:DeleteObject` appears nowhere in the policy. The statements are visible in the review-only copy, and the customer runs only the **Connect storage** dialog box's file.